**Who the workers are in Claude Code's parallel approaches**

Subagents, agent view, agent teams, dynamic workflows, and projects all use the same kind of worker: a Claude session. The five Claude Code approaches differ in who coordinates and where the work runs, but none of them uses a different tool as the worker. To involve another tool in the work, expose it to Claude as an MCP server, where MCP is the open standard of that name.